`tool_result` blocks, which return tool output to Claude in the Messages API, follow a fixed arrangement after parallel tool calls. Every `tool_use` block in Claude's response gets one `tool_result`, and all of them go in the next user message. In Python, the loop appends Claude's response `resp` as the assistant turn and then the list `results` as a single user turn:

```python
messages.append({"role": "assistant", "content": resp.content})
messages.append({"role": "user", "content": results})
```